**Q: If I ask Claude to have an envelope opened through LZ Virtual Mail, it works for any item and I get the scan right away, correct?**

Neither part is guaranteed. Through LZ Virtual Mail, which brings LegalZoom Virtual Mail's digitized postal mail into Claude, you can request that eligible items be opened and scanned. The word "eligible" matters, since some features depend on your account, plan, verification status and the actions available for each mail item. On timing, physical mail requests may require processing time, and you can check a request's progress from Claude. Besides scanning, you can archive, organize or securely shred mail, again only where the mail is eligible.